The Message Batches API, which runs Claude Messages API requests asynchronously, sets one limit on what goes in and another on how long the output is kept. On the way in, a single batch holds up to 100,000 requests or 256 MB. On the way out, results remain fetchable for 29 days. That period is counted from the creation of the batch, not from the time that processing ended.